Among Claude Opus models, a base price of $15 per million input tokens and $75 per million output tokens, together with 200K tokens of context and 32K tokens of max output, identifies a pair of retired versions. A team that still depends on one of them has few platforms left. Claude Models on Google Cloud (Google managed) is exempt from the retirement for both Claude Opus 4 and Claude Opus 4.1. Bedrock is exempt for just one of the pair, Claude Opus 4.1.